An estimator pricing a make-to-order job with Claude is not meant to supply the labor, burden and margin rates again on each run. The real values are captured at setup, and a note saying who keeps the rates would not count as capturing them, even though the figures are commercially sensitive. That capture is the job of the `onboarding` skill in the Claude for Manufacturing plugin, and its quote-build skill later resolves each rate when a cost buildup needs it.